**One old number becomes two new ones**

On Claude Opus 4.6, 4.5 and 4.1, the figure 1,568 served as both the pixel limit on an image's long edge and the visual token limit. Claude Opus 5.6 separates them: 2,576 pixels for the long edge and 4,784 for visual tokens. A rescaling function for points or bounding boxes therefore needs each value updated individually, since the older, lower limits can yield incorrect coordinates. You don't have to turn anything on to get the larger limits. They come from high-resolution image support, which is automatic on this model.